Workload Identity Federation (WIF) gives a Google Cloud workload access to the Claude API in three runtime steps. First, the workload fetches a Google-signed identity token for its attached service account from the metadata server. Next, it exchanges that identity token at `POST /v1/oauth/token`. Last, it calls the Claude API with the access token that the exchange returned. The flow applies to Cloud Run, Cloud Functions, App Engine, Compute Engine, and GKE with Workload Identity, once an issuer, a service account and a federation rule exist on the Anthropic side.